**When Anthropic acts as an independent processor**

Anthropic handles conversation data as an independent processor for Microsoft, and runs the Claude models itself, when Claude Desktop on third-party (3P) is set up with Microsoft Foundry. An organization comparing providers will find a different arrangement elsewhere. Data handling at the inference endpoint falls under the cloud provider's governance when the app is pointed at Amazon Bedrock or at Google Cloud's Agent Platform.